Backward compatibility in the Anthropic C# SDK is taken seriously, with the aim that developers can rely on a smooth upgrade experience. The commitment sits alongside the versioning scheme of the `Anthropic` NuGet package, which generally follows SemVer (Semantic Versioning) conventions. It isn't absolute: minor versions may still alter undocumented internals, or make incompatible changes that aren't expected to impact the vast majority of users.